**Walkthrough: a question and a follow-up in Hebbia's Matrix**

Matrix is the part of Hebbia's knowledge-work platform that lets users analyze hundreds of documents simultaneously. This walkthrough follows an investment analyst through the roles that Hebbia's Claude customer case study assigns to Claude.

1. **The analyst asks in everyday language.** Claude enables natural language interaction, so no technical prompt has to be written. Raymond Verbeke, Strategy Lead at Hebbia, noted that investment analysts love no longer needing to become prompt engineers, since Hebbia translates natural language into the most performant prompts.

2. **Prompts are generated.** Claude produces the prompts for complex analysis. Hebbia has called its prompt generator "largely inspired by the Anthropic prompt generator," and the approach spares users from mastering prompt engineering.

3. **Light work goes to Claude Haiku.** Metadata and quick summaries come through Claude Haiku, for which the case study gives no version number.

4. **Technical documents get close reading.** Claude supplies the detailed analysis of these.

5. **The analyst asks a follow-up.** The question is new and only a handful of tokens long (tokens are the units of text that a model processes), while the document is exactly the same as before. Prompt caching, a Claude capability that reuses repeated input, suits this pattern. The case study says that with 95% of tokens repeated across document analysis, caching can reduce response times by up to 85%.

Hebbia regarded caching as key to the last step, where users iterate rapidly. Product Manager Divya Mehta said: "With prompt caching, the minute users ask a follow-up question, we can load responses instantly."